**Q: I went looking for MCP Inspector among the chat apps in the MCP extension support table and couldn't find it. How is that thing organized?**

The Model Context Protocol (MCP) Extension Support Matrix sorts clients into categories, and MCP Inspector sits under developer tools. The groups are:

- **Host applications:** apps where people use MCP servers directly, such as chat assistants, IDEs and coding agents. Claude (web), Claude Desktop and Claude Code are listed here.
- **Developer tools:** tools for building, testing and debugging MCP servers, namely Postman, MCPJam, MCP Inspector and the mcpc MCP CLI.
- **Frameworks and SDKs:** libraries for building your own MCP client or agent, such as the MCP TypeScript SDK and MCP Python SDK.
- **Platforms and gateways:** platforms that manage or route connections between MCP clients and servers.